**Q: Claude's browser task hit one of those "prove you're human" puzzles. Can Claude attempt it, or is that always on me?**

That depends on an organization setting called **CAPTCHAs and other human checks**. When it's on, you can select **Let Claude try** once a site shows a CAPTCHA, for example in Claude Desktop's built-in browser or in the Claude in Chrome extension.

The setting is off by default on both Team and Enterprise plans, so the option may be missing until an Owner or Primary Owner turns it on. Organizations that have enabled HIPAA can't use the setting at all. While it's off, you can still complete the check yourself.